**Q: I'm on the free version of Claude. Are projects something I'd have to upgrade for?**

No upgrade is needed. Projects are available to every Claude user, and that includes people with free accounts. A project is a workspace that holds its own chats along with a knowledge base of uploaded material and instructions that Claude uses in those chats.

The one number to remember on a free account is five: free users can create a maximum of five projects. If you plan to keep, say, one project for a thesis, one for recipes and one for a side business, you are well within that cap. You can get started from the Projects page at claude.ai/projects.